**Worked example: from a conversion drop to a cause with Fullstory**

The Claude marketplace listing for the Fullstory connector offers an illustration in which "conversion dropped 12%" becomes "the coupon field fails 5x more for logged-out users." The listing's point is that analytics tools give numbers and error logs catch only code exceptions, while Fullstory shows what users experienced, silent failures that never threw an error included. The capabilities it describes suggest how such an investigation could go.

**Defining the question.** The user describes a segment, metric or funnel in their own words. Claude discovers the product's pages, elements and events so that the request maps to the product. The connector's build tools are `build_segment`, `build_metric`, `build_multi_metric`, `build_funnel`, `build_journey` and `build_dashboard`.

**Computing.** On demand, Claude can run counts, rates, trends, funnels, journeys, dashboards and friction breakdowns by device, browser, geography or user property. A breakdown is the kind of result that can show one group of users failing more often than another. The compute tools are `compute_metric`, `compute_funnel`, `compute_journey` and `compute_dashboard`.

**Seeing the failure.** Turning to a session, Claude reads a compact timeline before anything else. It then jumps to the timestamp of the break and retrieves the screenshot, the DOM and the before/after screen diff, a sequence that the listing credits with keeping context light.